**List project attachments: response fields**

The List project attachments response in the Claude Enterprise Compliance API has three top-level fields: `data`, `has_more`, and `next_page`. In the example below, both entries carry `id`, `created_at`, `filename`, `mime_type`, and `type`. The `project_file` entry (an upload) adds `size_bytes` and `md5`, which the `project_doc` entry (plain text) does not show.

```json
{
  "data": [
    {
      "id": "claude_file_01UaT9wBcDfGhJkLmNpQrSv7",
      "created_at": "2026-04-10T08:09:10Z",
      "filename": "dashboard_mockup_v1.pdf",
      "mime_type": "application/pdf",
      "size_bytes": 482133,
      "md5": "56367e4d2705cc9c025ad07424e944f0",
      "type": "project_file"
    },
    {
      "id": "claude_proj_doc_01YnT8sBcWvUtXzQpMkRfDgH",
      "created_at": "2026-04-10T08:09:11Z",
      "filename": "requirements.md",
      "mime_type": "text/plain",
      "type": "project_doc"
    }
  ],
  "has_more": false,
  "next_page": null
}
```